**Q: My understanding is that Claude should skip `npm install` when it uses Anthropic's `pptx` skill. Correct? And how does it get a PDF out?**

Correct. The `pptx` skill in anthropics/skills says that `pptxgenjs`, `react-icons`, `react`, `react-dom` and `sharp` are preinstalled in its sandbox. Claude should write the script and call `require('pptxgenjs')` directly, running `npm install` only if a `require` fails.

PDF conversion goes through a LibreOffice wrapper that the skill supplies:

```
python scripts/office/soffice.py --headless --convert-to pdf deck.pptx
```

The wrapper exists because, according to the skill, bare `soffice` hangs in that sandbox.